**Questions and answers: Delivery Hero and monday.com at Code with Claude London**

*Which session featured these companies?*
Both took part in "Building AI-native at enterprise scale: monday.com, Doctolib and Delivery Hero," a session at Code with Claude in London. Doctolib was the third company. The session description introduces the group as "three of Europe's fastest-scaling tech companies" and says that no two made the same bet on Claude.

*What was monday.com's bet?*
According to the description, monday.com ships Claude inside its product. The users it reaches there are people who have never written code.

*What did Delivery Hero build?*
The description says that Delivery Hero built an autonomous agent on Claude and that the agent "now merges 100+ PRs a day." PR stands for pull request, a proposed change to a codebase. The count of more than 100 daily merges reflects the time at which the description was written.

*How do the two approaches differ?*
Delivery Hero applied Claude to code changes, through an agent that merges pull requests autonomously. At monday.com, Claude is part of the product itself, and the audience named in the description is users without coding experience.

*Did the session cover only successes?*
No. Besides what the companies built, its stated topics included where their work broke and how they stay ahead of a model that changes every few months.